**Feeding commits since the last tag into a Claude Code skill**

Writing release notes requires knowing which commits landed after the most recent git tag. An example in the claude-code-setup plugin's skills reference supplies both pieces of information by running commands before the skill starts. The last tag comes from this line:

```yaml
- Last tag: !`git describe --tags --abbrev=0`
```

The commits between that tag and `HEAD`, one per line, come from this one:

```yaml
- Commits since last tag: !`git log $(git describe --tags --abbrev=0)..HEAD --oneline`
```

Claude does not trigger the skill itself, as its frontmatter sets `disable-model-invocation: true`. In anthropics/claude-plugins-official the example goes by the name `release-notes`.